**Scope of CMEK external key configs**

CMEK external key configs in the Claude API, represented by the beta `BetaExternalKey` object, are scoped to the organization. Workspaces relate to them by attaching to a config. The organization-level scope is visible in the route used to read one, `GET /v1/organizations/external_keys/{external_key_id}`, which sits under `/v1/organizations` and retrieves a config in the caller's organization by its ID.